An advisor tool entry in a Claude API request (beta) carries its own `model` field, and that field selects the advisor, the higher-intelligence model consulted for planning. The executor, which generates most of the tokens, stays in the request's top-level `model`. This request excerpt uses Claude Haiku 5.5 as executor and Claude Opus 5.6 as advisor:

```json
{
  "model": "claude-haiku-5-5",
  "tools": [
    {"type": "advisor_20260301", "name": "advisor", "model": "claude-opus-5-6"}
  ]
}
```

Claude Opus 5.6 requires data retention, so an organization that doesn't meet the requirement names `claude-opus-5-5` in the tool entry.